**Q: Zoom Auto Dialer API: base URL? And where's the spec?**

The base URL is `https://api.zoom.us/v2`. The canonical OpenAPI JSON is at https://developers.zoom.us/api-hub/auto-dialer/methods/endpoints.json.

Both values appear in `references/auto-dialer.md`, the Auto Dialer reference in the rest-api skill of the Zoom plugin, a partner-built Claude plugin in the anthropics/knowledge-work-plugins repository. The reference states that its methods and paths are generated from the `paths` object of the official Zoom API Hub document. Each listed path goes after the base URL. For example, `/dialer/call-lists` becomes:

```
GET https://api.zoom.us/v2/dialer/call-lists
```